During a design review, a security engineer named Kwame asks what happens if someone captures a signed token from the company's identity provider and presents it to Anthropic a second time.

For issuers managed with the Anthropic Terraform provider (public beta), the answer lies in `check_jti`, an optional boolean on the `anthropic_federation_issuer` resource. It sets whether the jwt-bearer exchange enforces JTI single-use, which is replay protection, for tokens from that issuer. `jti` is the token's identifier claim. The setting defaults to true and can be written explicitly:

```terraform
resource "anthropic_federation_issuer" "example_federation_issuer" {
  issuer_url = "https://token.actions.githubusercontent.com"
  name       = "github-actions"
  check_jti  = true
}
```

Kwame needs to note one limit. The check applies only to assertions that carry a `jti` claim. Tokens without one are accepted without single-use enforcement, even when `check_jti` is true.